**How to word a request for a grant report draft**

A request for a grant report can begin by naming the funder that is owed the report, then make three asks of Claude: use "their form," "show the source of every figure," and "leave a placeholder where a number is missing." It can end by reserving one job for the user, who will write the reason for any budget line where spending went above the plan. That is the shape of the sample prompt for `/grant-reporting`, a Claude for Nonprofits skill in Claude Cowork.